**Could a restore make an agent workflow do the same job twice?**

*I assumed a restored database is just a snapshot and nothing executes until someone triggers it. We're rolling back self-hosted Claude Managed Agents and several dynamic workflows were busy when the backup ran.*

That assumption doesn't hold for backups taken on release 0.20.0 or later. Once a server starts on the restored database, it resumes every dynamic workflow run that was open at the time of the backup, and a resumed run can repeat its actions. Deal with them while no server is running: use `cma-server sched` to list the runs, and end each one that must not continue. The documentation inside the new release's archive explains how to list and end runs with that command. A backup from a release earlier than 0.20.0 doesn't need this step.